# Questions and answers about build-mcp-server

**What is it?**
It is a skill (version 0.1.0) in the mcp-server-dev plugin of Anthropic's claude-plugins-official GitHub repository, and the starting point for building a Model Context Protocol (MCP) server. After questioning the user about the use case, it settles on remote HTTP, local stdio or MCPB (a local server packaged with its runtime), selects a tool-design pattern and passes work to specialized skills.

**Why does it have Claude fetch documentation first?**
Claude has auth types, review criteria and limits that the generic MCP spec lacks. The skill directs Claude to load `https://claude.com/docs/llms-full.txt`, the full Claude connector docs export, ahead of any answers or scaffolding.

**Does the audience change the advice?**
It does. Local stdio, the easiest to prototype, is acceptable for one developer or a team on their own machines. A server for anyone to install should be remote HTTP, which is strongly preferred, or MCPB if it must be local. An MCP app, remote or MCPB, suits Claude desktop users wanting UI widgets.

**Why is remote preferred?**
The skill's case for remote streamable HTTP has four parts. Users add a URL with no install friction. The developer controls upgrades on one deployment serving everyone. The server can handle redirects, DCR (an auth flow) and token storage, so OAuth works properly. Claude desktop, Claude Code, Claude.ai and third-party MCP hosts can all use it.

**When is a simple form insufficient?**
Elicitation, in which the host renders a native form, gives way to `build-mcp-app` widgets for live updates, visual previews, scrollable or searchable lists, and nested or complex data.